**Q: Product mix pie in a strip profile: which PptxGenJS options?**

The example in the fsi-strip-profile skill, from the investment-banking plugin of Anthropic's anthropics/financial-services repository, passes `pptx.charts.PIE` to `slide.addChart()`. Percentages come from `showPercent: true`, the legend from `showLegend: true`, and the legend's position from `legendPos: 'r'`. Slice colors are set by `chartColors`, an array of hex codes, and the example gives three codes for its three sample categories. A strip profile is the company profile slide set that the skill produces for pitch books and deal materials.

```javascript
slide.addChart(pptx.charts.PIE, [{
  name: 'Product Mix',
  labels: ['Footwear', 'Apparel', 'Equipment'],
  values: [68, 29, 3]
}], {
  x: 5.0, y: 4.1, w: 4.5, h: 3.0,
  showPercent: true, showLegend: true, legendPos: 'r',
  chartColors: ['FF6B35', '2C2C2C', '4A4A4A']
});
```